# Federated and attested-device actors in Compliance API activity records

Every record returned by the Compliance API endpoint `GET /v1/compliance/activities` has an `actor` object that describes who performed the action. Two of the actor types are `federated_actor` and `attested_device_actor`.

## `federated_actor`

A federated actor is an external identity that a trusted provider vouches for. It acts without an Anthropic-provisioned account or service account. The nested `provider` object names the asserting party and takes one of four types:

| `provider.type` | Asserting party | Fields |
|---|---|---|
| `aws` | The AWS account the organization is bound to | `account_id`, `signed_principal` |
| `azure` | The Azure subscription the organization is bound to | `subscription_id` |
| `gcp` | The GCP project the organization is bound to | `project_number` |
| `oidc` | A customer-registered OIDC federation issuer | `issuer` (optional, nullable) |

For AWS, `signed_principal` is the AWS-signed ARN of the IAM principal that requested the token. For OIDC, `issuer` is the federation issuer's URL, and it is null when the presented credential failed verification.

Alongside `provider`, the actor can have a `subject`, which is the provider's verified identifier for the caller. Its form depends on the provider, so it should be read together with `provider.type`. The fields `subject`, `ip_address` and `user_agent` are all optional and may be null.

## `attested_device_actor`

This type represents an attested mobile device that authenticated through Apple App Attest. It has two string fields that are not optional, `external_client_id` and `kid_hash`. Its `ip_address` and `user_agent` are optional and nullable, just as they are on a federated actor.